`claude plugin enable` in Claude Code rejects a `--scope` value when two things are both true: the plugin isn't declared at that scope, and that scope doesn't take precedence over the one that declares it. For a plugin named `formatter` declared at project scope, this command fails:

```bash
claude plugin enable formatter --scope user
```

The error reads `Plugin "formatter" is installed at project scope, not user. Use --scope project or omit --scope to auto-detect.`